Someone who rejoins a Claude Platform organization through a fresh invitation cannot go back to the Claude API keys they personally owned before. New keys must be created, and any script holding an old value needs the replacement. The cause is how personal keys are handled on removal from the organization: they are archived at that point, and re-inviting the user does not restore archived keys.